Felix is writing the policy for an AWS KMS key that will encrypt a Claude project's stored data. His organization is not on Claude Platform on AWS. He copied one identifier from the project's details into the policy and assumes the configuration is finished.

The identifier he copied is the Workspace's `compartment_id`, which names its encryption compartment and scopes an AWS KMS customer-managed encryption key (CMEK) that isn't bound to a user profile. For his organization, it is not the whole configuration. Unless an organization is on Claude Platform on AWS, the required CMEK key configuration includes a separate value used during key validation. The CMEK integration guide describes that required configuration, so Felix follows it to include the validation value.

Claude Platform on AWS is the exception. It has no separate validation value, and the key is validated against the Workspace's own `compartment_id` when attached.